**Q: I have a `number` parameter on an MCP tool and want it mirrored to a header with `x-mcp-header`. Numbers are primitives, so that should be fine?**

Type `number` is specifically ruled out. SEP-2243, the Model Context Protocol proposal for Streamable HTTP headers (created 2026-02-04, status Final), says `x-mcp-header`, the schema annotation that mirrors a tool parameter into an `Mcp-Param-{name}` header, MUST only be applied to three primitive types: integer, string and boolean.

Integers carry a further limit. Their values MUST lie within JavaScript's safe range, −2^53+1 to 2^53−1. If you annotate the `number` parameter anyway, a client using Streamable HTTP MUST leave that tool out of the `tools/list` result. These are the rules as accepted, and the current MCP specification governs any later revision.